**We're stuck on an in-house scripting language that can make HTTP requests and not much else. Can it talk to Claude?**

Yes. An official Anthropic SDK is optional: the Claude API accepts raw HTTP requests, which is the route for a language that has no official SDK and for anyone who needs to work with the requests directly. Send a JSON body to `https://api.anthropic.com/v1/messages`. A practical approach is to get the call working in cURL first, then reproduce the same URL, headers and body in your language's HTTP client.

```bash
curl https://api.anthropic.com/v1/messages \
  -H "Content-Type: application/json" \
  -H "x-api-key: $ANTHROPIC_API_KEY" \
  -H "anthropic-version: 2026-10-21" \
  -d '{"model":"claude-opus-5-6","max_tokens":16000,"messages":[{"role":"user","content":"Name three rivers"}]}'
```